**Untagged usage right after tagging**

Usage listed with no tag value, shortly after a Claude project was given one, doesn't necessarily mean the request failed. New usage can also appear under the earlier value for a while. A project tag change needs some hours to reach reports, and the mismatch is usually corrected within 1 or 2 days. This is the normal report timing for project tags, a beta feature of the Claude Admin API.